**The `description:` field and the "When to invoke" section**

The `description:` field and the "When to invoke" section are the two places where a Claude Code plugin agent file talks about triggering, according to the triggering guide in the plugin-dev plugin's agent-development skill. The field lives in the YAML frontmatter, is loaded into context whenever the agent is registered, and is what the harness uses to decide when to dispatch. The "When to invoke" section sits in the agent body, is loaded only when the agent is actually invoked, and holds worked scenarios as a bullet list of prose descriptions.